Amara, a bioinformatics student, clones a lab's pipeline repository. It has an `AGENTS.md` at the top, another inside an `alignment` subdirectory, and no `CLAUDE.md` anywhere. She starts Claude Code at the top and wants to know which notes reach the model.

The built-in agents-md plugin decides this, and its default mode, `claude-md-or-agents-md`, applies. A project with no instruction files of its own gets its `AGENTS.md` files instead, loaded exactly where and how `CLAUDE.md` would be.

Two things follow. First, every `AGENTS.md` and `.claude/AGENTS.md` on the path from the root down to the working directory joins the instruction files that the engine renders, so the top-level file is in. Second, a `Read` under a subdirectory attaches that directory's `AGENTS.md`, unless a `CLAUDE.md` there claims it. The `alignment` notes therefore arrive when a file under `alignment` is read.